**What's in the written valuation document from the initiating-coverage skill, and how long is it?**

Task 3 of the initiating-coverage skill in anthropics/financial-services produces a written analysis of 4-6 pages named `[Company]_Valuation_Analysis_[Date].md`. Its contents are:

- An executive summary with the price target
- Discounted cash flow (DCF) analysis with a sensitivity table (1 page)
- Comparable companies analysis with a statistical summary (1 page)
- Precedent transactions, if applicable (0.5 page)
- Valuation summary and football field, a chart of each method's low-to-high range (0.5 page)
- Investment recommendation (1 page)
- Key catalysts and risks (1 page)